A makerspace booking assistant on `claude-opus-5-6` sends 3D models to a slicer that needs several minutes per file. Its developer wants Claude to pause until slicing ends and wonders which side does the pausing.

With async tools on the Claude Messages API, the application does. It answers the slicing call right away with a `tool_result` whose `status` is `"running"`. When Claude has nothing else to do or say, it calls the wait tool, which must be declared in `tools`:

```json
{ "type": "wait_20261101", "name": "wait" }
```

The application then holds back its answer to that `wait` call. No request is open in the meantime. Once the slicer finishes, the application sends a new request containing a result for `wait` and a second result for the slicing call with the outcome.